**Does anthropic-java do anything about idle-connection drops while waiting on a slow reply?**

Yes, partly. The Anthropic Java SDK pings the Claude API periodically so that the connection stays alive. The pings are aimed at networks that close a connection once it has been idle for a certain period of time, which can make a request fail or time out before any response from Anthropic arrives.

Treat this as a mitigation, because the pings lessen the effect of those networks without guaranteeing that the connection survives. The guidance for long requests stays the same: avoid a large `maxTokens` value on a non-streaming call, and consider streaming when a request is going to run for a long time.